Law firms and legal tech companies are among the builders of tools for the gallery of artifacts in Claude for Legal, according to Anthropic's changelog. Artifacts are interactive tools made for particular legal tasks, and these contributions sit alongside others such as Cite check and Matter board. The example that Anthropic gives of an artifact from legal tech companies and law firms is Harvey Intake.